Handling complex legal workflows and staying flexible enough to evolve with changing client needs were the two demands that one legal technology platform placed on an AI model. During its evaluation of models, the company therefore put intelligence and adaptability first. Anthropic's customer story reports these criteria for Legora, a small company in Europe that went on to use Claude throughout its platform.